**Q: I believed server-side fallback retries any refusal whatsoever. A streamed agent turn just got refused during a tool call with no retry, so what else is exempt?**

The Claude API's server-side fallback beta has several cases in which it stops. An open tool-use block in a stream, your case, is one. The others in this group are a refusal whose category is excluded, a category for which default routing has no model, and a declined compaction summary.

In all four you get the previous model's refusal, no later `fallbacks` entry runs, and `stop_details.recommended_model` is `null`. A workspace rate limit of 0 on the fallback model yields `null` too. A rate-limited or overloaded fallback model also ends the attempts but is named in that field. Requests with a schema have further cases of their own.